Bringing projects, chats, files, and project memory out of the standalone Claude Science app and into Claude depends partly on the plan. Team and Enterprise users might need their admin's permission beforehand, whereas Pro, Max, and Ultra users are free to do it whenever they choose. The transfer starts on the machine where the app was used, by visiting claude.ai/move-claude-science.